**If an MCP server adds a tool halfway through a chat, does the user have to start a new conversation before the model can use it?**

Not if the AI application follows Model Context Protocol (MCP) tool-change notifications. When a `notifications/tools/list_changed` message arrives, the application refreshes its tool registry, which gives conversations already in progress access to the most current set of tools. The LLM can then adapt dynamically to new functionality as it becomes available. For this to work under protocol version 2026-07-28, the client must have requested `"toolsListChanged": true` in its `subscriptions/listen` filter, and the server must have declared `"listChanged": true` in its tools capability. Notifications can be missed, particularly across transport reconnects, so the client should also poll for the tool list.